**Hiding feature announcements and turning on tool search in Claude Desktop**

To stop Claude Desktop from showing feature announcements, an administrator sets this in a local JSON file or bootstrap remote configuration:

```json
{ "featureDiscovery": { "disabled": true } }
```

To turn on tool search, the JSON is:

```json
{ "workspace": { "toolSearchEnabled": true } }
```

Each is a boolean, and each arrived with v1.21459.0, released on 2026-07-14. Under device management (MDM, by plist or registry), the announcement switch goes by `disableFeatureDiscovery` and the tool search switch by `toolSearchEnabled`.